**Half our traffic goes through Bedrock. Is an automated Claude upgrade platform-aware?**

*Last time someone did this by hand, they pasted plain model IDs into the Amazon Bedrock path. Would the skill repeat that?*

Cloud platform detection in `/claude-api migrate` is meant for this case. The `claude-api` skill's migration preserves platform-specific model ID formats, and the `anthropic.` prefix on Amazon Bedrock is one example, so your Bedrock IDs keep their prefix when the model changes. Detection has a second effect: the skill skips changes for features that are unavailable on partner-operated platforms. If the cloud code path receives fewer edits than you expected, a feature missing from that platform can be the reason.